Per-workspace spend limits and rate limits let a Claude API organization protect its workspaces from overuse. They only work downward: no workspace limit can lift the organization's own limits. Availability also depends on the platform. On Claude Models on Google Cloud (Anthropic managed) and on Claude Platform on AWS, the default workspace can't have a spend limit. Claude Platform on AWS additionally offers no rate limit configuration per workspace.